**Q: The M2Immo plugin for Claude is just a single connector, right?**

No, it contains more than that. M2Immo, the Claude marketplace plugin for new-build homes and land in France, includes one connector and two skills. The connector is named M2immoneuf and connects to `app-promoters.m2agent.co`. The two skills have French names: `comparer-programmes-et-lieux` and `consulter-le-catalogue`. The first compares several new-build residences and places them on a map, while the second searches, compares and checks homes and land. Both skills work with the M2Immoneuf catalogue. Note that the plugin itself is called M2Immo, whereas the longer name M2immoneuf belongs to the connector.